**Q: I'm copying the session context setup from the Zoom plugin's Video SDK Linux example and saw `autoLoadMutliStream`. That's really how the example spells it, right? And where does the JWT go?**

Yes, the session-join example writes the field with "Mutli", and it sets it to `true`. The JWT goes in the `token` field of the same `ZoomVideoSDKSessionContext` struct, which is later passed to `joinSession()`. Alongside it the example sets the session name, password and user name, plus an idle timeout of 40 minutes:

```cpp
ZoomVideoSDKSessionContext session_context;
session_context.sessionName = sessionName;
session_context.sessionPassword = sessionPassword;
session_context.userName = userName;
session_context.token = jwtToken;
session_context.sessionIdleTimeoutMins = 40;
session_context.autoLoadMutliStream = true;
```